**October 28, 2025: a retirement or a deprecation?**

*That date appears twice in my Sonnet notes with different labels. Did I copy something wrong?*

Your notes are right, because Anthropic did both that day. It retired the two Claude Sonnet 3.5 models, `claude-3-5-sonnet-20240620` and `claude-3-5-sonnet-20241022`, which had been deprecated on August 13, 2025. It also deprecated Claude Sonnet 3.7 (`claude-3-7-sonnet-20250219`), which kept working until its retirement on February 19, 2026.

A deprecated model still functions but is no longer recommended, while requests to a retired model fail. All three IDs are retired on Anthropic-operated platforms such as the Claude API, and all three share one recommended replacement: `claude-sonnet-5-5` (Claude Sonnet 5.5).